**Could someone paste a full example of the new-style block? My current agent has two helpers and an advisor, and I keep getting the nesting wrong.**

This block moves a Claude Managed Agents (beta) agent from `coordinator` to `multiagent_20261001` with two subagents and Claude Opus 5.6 as the advisor model:

```json
{
  "multiagent": {
    "type": "multiagent_20261001",
    "subagents": {
      "type": "enabled",
      "predefined_agents": [
        { "type": "agent", "id": "agent_01J8XkN5uT3vHpLqRfWdY2" },
        { "type": "agent", "id": "agent_01HqR2k7vXbZ9mNpL3wYcT" }
      ]
    },
    "advisor": { "type": "enabled", "model": "claude-opus-5-6" }
  }
}
```

The list nests inside `subagents`, while `advisor` sits beside it. Swap in your own agent IDs and send everything in one update. With `workflows` and `subagents.inline_agents` absent, both default to enabled. This type isn't available on Amazon Bedrock.